Before relying on Claude for the music in her bookshop, Ines wants to know how many kinds of request it could handle on her speakers. Some days she wants a whole record, other days one song, one musician or a radio station, and she needs a way to stop the sound during author readings.

The Sonos plugin for Claude lists ten playback tools:

```
play_album
play_artist
play_track
play_playlist
play_radio
play_station
play_sonos_favorite
play_sonos_playlist
play_player_line_in
pause
```

The list has separate entries for albums, artists and tracks, and it names both `play_radio` and `play_station`. It also includes both `play_playlist` and `play_sonos_playlist`, along with `play_sonos_favorite` and `play_player_line_in`. For the readings, `pause` is the entry that fits what Ines needs.